A secondhand bookstore's stock-check agent accumulates lookup results as it works. Its developer intends to have older material removed from the conversation during each run and has already written the expected saving into the quarterly plan.

That removal is context editing, one of the token-hygiene levers on the Claude Platform. Token hygiene in general counts as a free win, since it cuts spend without lowering output quality, but context editing comes with a caveat. In Anthropic's measurements it cost more than it saved on the short run and changed nothing on the long one.

The saving should not be booked in advance. The developer turns on prompt caching, trims tokens that the agent never needed, and then runs the same stock checks with and without context editing. Anthropic's results are internal and directional, so the store's own comparison decides.